**Working on voice AI agents from Claude**

Someone who wants to build a voice AI agent on Vapi, test it and then manage it can do that work from Claude. The Claude marketplace lists a plugin for this purpose, pairing a connector with skills on topics that include prompts, tools and webhooks. That plugin is named Vapi, and its marketplace page is claude.com/marketplace/plugins/vapi, where the stated purpose is to "Build, test, and manage Vapi voice AI agents from Claude".